A small lender in Australia is considering a loan with a personal guarantor, and the loan officer wants to see whether that person's name turns up in bankruptcy records. She uses Claude and would like to know which tools handle the check.

Bankruptcy checks are among the real-time registry searches that the InfoTrack plugin for Claude performs, and its Claude marketplace listing names three bankruptcy tools:

```
bankruptcy_name_search
bankruptcy_extract_record
bankruptcy_mcp__get_bankruptcy_context
```

By their names, they cover a name search, extracting a record and getting bankruptcy context. The prefixes differ, which matters when she writes the names down for colleagues: `bankruptcy_name_search` and `bankruptcy_extract_record` begin with plain `bankruptcy_`, while `bankruptcy_mcp__get_bankruptcy_context` uses `bankruptcy_mcp__` with two underscores after `mcp`.